Adding a system message after a Claude API conversation is already under way is possible on models that accept it, through the Claude Platform feature named mid-conversation system messages. An application that uses prompt caching should review how an appended message affects the cache, which Anthropic documents. One variant, the turn-scoped message, comes with a beta header of its own.